**What is Macaly Cloud? I saw the name among the Claude plugins.**

Macaly Cloud is a plugin listed in the Claude marketplace. It lets you build and publish websites and web apps, store data, and add user accounts directly from Claude. Those three abilities cover the visible site or app, the information it keeps, and the sign-in that people use to reach it. The plugin's listing has an "Add to Claude" link, and Macaly supplies the hosting and the database behind whatever you make.